**`total_plugin_count` and the manifest error fields**

`total_plugin_count` gives the number of plugins declared in `marketplace.json`, as seen by marketplace validation in the Claude Enterprise Plugins API. It is `0` if that file could not be read. Two neighboring fields, `manifest_error` and `manifest_error_code`, are populated when validation could check nothing. The causes are an unreadable repository or archive, and a `marketplace.json` that is missing, malformed or over a limit. Both `validate_repository` and `validate_archive` return these fields.